**Two paths to a Managed Agents session ID**

Linking a flagged message to its session on Anthropic's Claude Managed Agents service depends on how the read turns out. On Claude Platform, a successful read with the beta Safety Cases API returns `details.content`, where the session's ID is found the same way as in a Transcript file. Some of these sessions' flagged messages answer with a 404 error instead. In that situation, open the workspace's Case bucket and get the ID from the Transcript file.